Monk is an MCP server listed in the Claude plugin marketplace at claude.com/marketplace/plugins/monk. Its listing describes it as an "MCP Server for interacting with Monk Finance Platform." The same page carries an "Add to Claude" link, which opens in a new tab and is the way to add the server to Claude from the listing.